**Comparison: Juno's early user experience before and after Claude Opus**

Juno, an AI health assistant for chronic illness, runs on a mix of Claude models. Anthropic's case study of the company reports two results from moving from Claude Sonnet to Claude Opus. Both concern a user's earliest contact with the app, but they measure different things and have different explanations.

| | Conversion | Retention |
|---|---|---|
| What was measured | First-conversation conversion | Next-day retention |
| Reported change | Up 3 to 4% | Up 10%, across 4,000 users |
| Explanation given | New users reached a moment of value sooner | Claude Opus could take in the full onboarding in one pass |

The retention result depends on the context window, which is the amount of material a model can take in at once. Juno's onboarding runs to about 50 slides of personal history, and the large context window of Claude Opus let the model process all of it together.

Claude Sonnet was not dropped from the product. It carries the everyday conversation, meaning the daily check-ins in which someone describes how they feel. Claude Opus also takes the tool calls where accuracy matters most, and Claude Haiku extracts symptoms from transcripts.

The 4,000 users behind the retention figure are a smaller group than Juno's total base, which passed 100,000 users following the app's launch in October.